A private bank adviser is drafting a client note on EURUSD and wants to say whether today's rate is near the top or bottom of the past year, and which way it has been heading.

Historical spot context is step six of `/analyze-fx-carry`, a command in the LSEG Financial Analytics Plugin in the GitHub repository anthropics/financial-services. The command tells Claude to call `tscc_historical_pricing_summaries` for the pair's RIC, its instrument code, with these settings:

```
interval: "P1D"
tenor: "1Y"
```

That requests daily data over one year. Claude then assesses three things: the 52-week range, the current position in that range and the trend direction. The findings go into the historical context part of the final carry report, alongside spot and forward pricing.